**Q: I figured sessions clean up after themselves. What's the actual risk if several Claude Tag sessions share a container on our self-hosted runners?**

A shared container keeps data from earlier work. In a self-hosted environment for Claude Tag (Claude in Slack), shared containers leave behind session transcripts and Claude Tag memory, the facts Claude saves while working. That includes memory from private channels and group DMs.

A later session on the same container or disk can read those leftovers and can also change them, so content from a private conversation is exposed to an unrelated session and open to alteration. To prevent this, Anthropic strongly recommends one fresh container or VM per session, destroyed when the runner process exits, with no filesystem reused between runner restarts.